An investment research tool lets analysts upload slides from earnings presentations and ask questions about them. On simple graphics the answers are fine. On a crowded chart with a dozen overlapping lines and tiny axis labels, the answers from Claude Fable 5.1 miss details, and the developer has been trimming images by hand before sending them.

The remedy is to give the model its own tools to crop and zoom. On complex visual inputs such as dense charts, Claude Fable 5.1 does its best work when it can iteratively analyze, crop, and visually verify what it sees. For the full benefit, the developer runs the model as an agent with access to a container holding the raw images and basic image-processing libraries such as PIL and OpenCV. If a container is too much overhead, an image-cropping tool alone also helps.